Every assistant at Hannah's architecture firm should see the same project directory, and she does not want to enter them one at a time into the Claude Tag gateway sample's config.

An `organization_principals` entry in `config.yaml` gives every agent in an organization the same access without pinning each one. Its key is the organization's subject prefix, everything in the agents' subjects up to and including `/agent/`:

```
wimse://identity.anthropic.com/org/<YOUR_ORG_ID>/agent/
```

Hannah copies this from the "Subject prefix" value shown where she registers the gateway, and starts from the commented-out entry in the example config of anthropics/claude-tag-wif-gateway-sample.

The prefix must be complete and end in `/agent/`; the gateway refuses to start on any other value. That rule means one organization ID can never match another ID that merely starts with the same characters.